**Argument syntax for `/review-fi-portfolio` in the LSEG plugin?**

The command, part of the partner-built LSEG Financial Analytics Plugin in anthropics/financial-services, declares this argument hint:

```
argument-hint: "<ISIN1,ISIN2,...> [scenario e.g. +100bp]"
```

First comes a comma-separated list of bond identifiers. After it you can add a rate scenario, which is optional. In a scenario, "bp" means basis points, or hundredths of a percentage point. With placeholders standing in for real identifiers, a call that tests a 100 basis point rise looks like this:

```
/review-fi-portfolio ISIN1,ISIN2 +100bp
```

Leave the scenario off and the command defaults to its standard grid of rate scenarios.